**Q: My Spring AI weather JAR is built. What exactly do I write so Claude for Desktop starts it, and what does each part mean?**

Put this in `claude_desktop_config.json` (macOS/Linux form):

```json
{
  "mcpServers": {
    "spring-ai-mcp-weather": {
      "command": "java",
      "args": [
        "-Dspring.ai.mcp.server.stdio=true",
        "-jar",
        "/ABSOLUTE/PATH/TO/PARENT/FOLDER/mcp-weather-stdio-server-0.0.1-SNAPSHOT.jar"
      ]
    }
  }
}
```

The entry gives Claude for Desktop two pieces of information. The key says that a Model Context Protocol (MCP) server named "spring-ai-mcp-weather" exists. The `command` and `args` values say how to launch it, which amounts to running `java -Dspring.ai.mcp.server.stdio=true -jar` with the JAR's path. That path must be absolute. Save the file and restart the app.

Because this Java server uses STDIO, keep `System.out.println()` and `System.out.print()` out of it, since writing to stdout corrupts the JSON-RPC messages. The server uses MCP protocol version 2025-11-25.